**Q: How does Anthropic keep its Slack data agent's funnels, charts and write-ups from coming out differently every time?**

Anthropic's data team wrote the conventions down as skills, markdown instruction files mounted for Claude Tag, and described them in August 2026. The funnel analysis skill holds canonical stage definitions for key product funnels, so a question like "where are users dropping off in onboarding?" is answered consistently across responses. The charting skill covers which chart type suits which question, color palettes, and when a table is clearer than a plot. The analytical writing skill sets the structure of a finding as TL;DR first, number, mechanism, caveat, along with the level of hedging appropriate to the degree of confidence.